**What the "Invite only" provisioning mode does to SCIM-managed users**

"Invite only" is a provisioning mode for Claude and Claude Console organizations, set under Global SSO Configuration on the "Identity and access" page. Selecting it stops SCIM, the provisioning method that syncs users from an identity provider, from automatically managing users. Existing users remain in the organization, but they are no longer subject to SCIM events. The mode is used in this way when migrating from one identity provider to another.